**Q: A heartbeat on one of our Claude API environment work items was refused with `heartbeat_precondition_failed`. My teammate figures the server saw the request, so the lease still got renewed. True?**

No, a refused heartbeat does not extend the lease. The Claude API's beta Environments Work endpoints describe the refusal in a `BetaHeartbeatPreconditionFailedErrorDetails` object, which has two fields. One is `error_code`, with the value `"heartbeat_precondition_failed"`. The other is `current_state`, a `BetaWorkLeaseState` object that shows the work item's lease as the server holds it.

Inside that `current_state`, the boolean `lease_extended` is always false. The same object also carries `last_heartbeat`, `state` and `ttl_seconds`, so you can see the stored heartbeat, the work item's state and the lease's TTL.